# Hiding Meeting Info Compared with Removing Buttons in the Zoom Meeting SDK

Two of the common questions handled by "Web Component View: UI Customization and Limitations" sound alike but get different answers. That document is a Meeting SDK web reference in the Zoom plugin, a partner-built Claude plugin in the anthropics/knowledge-work-plugins repository on GitHub. One question asks how to hide meeting info, the passcode or the invite URL. The other asks how to remove the Participants, Audio, Video or Share buttons. Both feed into a third question that the document also addresses, which is whether the Meeting SDK UI can be fully customized.

| | Hiding meeting info | Removing default buttons |
|---|---|---|
| Elements involved | Topic, MN, passcode, invite | Participants, Audio, Video, Share |
| Support | `customize.meetingInfo` selects the fields that Component View displays | Removing all built-in controls is not always supported |
| Caveat | The meeting's underlying security settings do not change | CSS hacks are brittle and can break across SDK updates |

Hiding meeting info has a dedicated option, but its reach ends at what the SDK UI displays. Button removal is where the Zoom plugin's reference sees a forum expectation mismatch: the SDK supports adding custom toolbar buttons, while taking away every built-in one is not always possible.

A further limit applies to button removal when the motive is a compliance or policy requirement. The reference gives "prevent recording/screen capture" as its example and says to treat such a requirement as not solvable purely via the SDK UI.